**A required parameter is missing from Claude's call**

Take a `get_stock_price` tool whose schema requires `ticker`, and suppose your validation finds a call from Claude that has no `ticker`. With the Claude Messages API, you answer by describing the error, after which Claude can retry with a corrected call:

```json
{
  "type": "tool_result",
  "tool_use_id": "toolu_01A09q90qw90lq917835lq9",
  "content": "Missing required parameter: ticker",
  "is_error": true
}
```

This block travels in the `content` array of the next `user` message, with `tool_use_id` set to the `id` of the faulty `tool_use` block. Any invalid call your code detects is handled the same way: a `tool_result` that names the error and carries `"is_error": true`.